**First check when Claude Code metrics are missing from Prometheus or Grafana**

After setup, Prometheus or Grafana may show no Claude Code metrics. Before any other step, the troubleshooting guide in Anthropic's GitHub repository `anthropics/claude-code-monitoring-guide` has the user confirm that telemetry is actually switched on. That confirmation is a single shell export:

```bash
export CLAUDE_CODE_ENABLE_TELEMETRY=1
```

The variable being set to 1 here is named `CLAUDE_CODE_ENABLE_TELEMETRY`.